**Am I right that Chatbase agents can do things in a store, like handle refunds, and not just answer questions?**

Yes, according to Chatbase's listing in the Claude marketplace. It says Chatbase agents take ecommerce actions, and it gives Shopify orders and Stripe refunds as examples. The same listing says the agents handle lead generation and lead capture, and that the leads they capture are sent on to your CRM (the system where you track customers and prospects) or to Zapier. These are actions of the Chatbase support agents that talk to your customers, as Chatbase describes them.